# What a Claude Code cloud session knows about your setup

Claude Code cloud sessions are available on Pro, Max, Ultra and Team plans, and to Enterprise users whose seat includes Claude Code. Each one begins from a fresh clone of your repository. Configuration of your own reaches the session when you commit it to the repo, while files that live only on your machine stay behind.

**Files inside the clone.** These are available because the clone contains them:

- `CLAUDE.md`
- `.claude/rules/`
- `.claude/skills/`
- `.claude/agents/`
- `.claude/commands/`

**Files in your home directory.** The user-level counterparts are not in the repository, so a cloud session does not receive them. This covers `~/.claude/CLAUDE.md`, `~/.claude/skills/`, `~/.claude/agents/` and `~/.claude/commands/`. A plugin enabled only in your user settings is missing too, because user-scoped `enabledPlugins` is stored in `~/.claude/settings.json` on your machine. To bring a skill, agent or command along, commit it to the repo's `.claude/` directory. Skills have a second route: cloud sessions automatically load the skills you enable on claude.ai.

**Sessions that load less.** Being in the clone does not guarantee loading in every kind of session. A cloud thread in a project picks up less repository configuration than a normal cloud session. It starts without the MCP servers in `.mcp.json` and without the hooks and permission rules in `.claude/settings.json`, and it can skip skills, agents and commands. PR Steward sessions and Approvals classifier runs also load less of the repository's configuration.